A trivia-writing tool routes each turn to Claude Fable 5.2 or Claude Fable 5, and its developer has written a cleanup step that trims the model's reasoning entries before resending a conversation, removing any that look empty.

The cleanup step should go. On Claude Fable 5.2, `thinking` blocks are passed back exactly as received on every turn, and empty blocks are included.

The routing has a separate consequence. Claude Fable 5 can't read Claude Fable 5.2's thinking blocks, so when a router or fallback hands a conversation from Claude Fable 5.2 to Claude Fable 5, the API drops them and Claude Fable 5 proceeds without that reasoning. The request succeeds, and the dropped input tokens aren't billed. The opposite move keeps the reasoning, since Claude Fable 5.2 reads Claude Fable 5's blocks.